**What the Models API tells you about fallback, and what it doesn't**

*I'm building an admin page for our Claude setup. Can it show both the legal backup models and where default fallback sends each refusal?*

It can show the first from the API, but not the second. The Models API returns a model's permitted fallback models in `beta_model_info.allowed_fallback_models` on `beta/models`. It doesn't publish the routing that `fallbacks: "default"` follows.

Two conditions govern the field. Your request has to send a `server-side-fallback` beta, because a `fallback-credit` beta by itself leaves the field out. The lookup is also offered on three platforms: the Claude API, Claude Platform on AWS, and Claude Models on Google Cloud (Anthropic managed).